According to Anthropic's guide "Using LLMs to secure source code," which covers working with Claude Opus, a model can write a security patch but a human still needs to own it. Generated patches can fail in predictable ways: fixing the symptom instead of the root cause, blocking legitimate input, or removing access to a dependent service. The guide's goal is to validate each patch as much as possible so human review takes less effort and the dev team can concentrate on nuances the model might be unaware of, such as incoming changes or code style.